Under two hours is how long bug resolution took at an Indian court-technology nonprofit after the change, down from investigations that had lasted half a day. Fewer issues also reached production, and the codebase became more robust. Anthropic's case study attributes the sturdier code to using Claude Code together with test-driven development at Adalat AI.